**Q: What did Anthropic announce for the Claude apps on May 1, 2025? I remember it was more than one thing.**

Anthropic announced three updates that day. The first was Integrations, a new way to connect your apps and tools to Claude. The second was an advanced mode for Claude's Research capability, which searches the web, your Google Workspace and your connected Integrations, and can research for up to 45 minutes before delivering a report with citations. The third was web search, which Anthropic made available globally for all Claude users on paid plans. The announcement was published under the title "Claude can now connect to your world."